Firmware engineer Anders works in a repository that pulls in a driver library as a git submodule, a nested repository pinned to one commit. He edits two files inside the library folder, runs `/diff` in Claude Code to check his work, and finds neither file listed.

This is how Claude Code's `/diff` command treats submodules. In the changes it reads from git, edits to files inside a submodule don't appear. The submodule shows up only when the commit it points to changes, and even then it is a single entry, with no list of the files within it.

The missing files therefore don't mean Anders lost his edits. Once the driver submodule points to a different commit, `/diff` will show one entry for it among the changes to the outer project.